**Q: A user sent me a screenshot: Claude Desktop on 3P is showing a short code after they clicked "Sign in with Microsoft". We use Microsoft Foundry and I never picked a sign-in flow. Is something broken?**

No, that is the device-code flow working as designed. Claude Desktop on 3P uses it whenever `inferenceFoundryAuthFlow` is unset or set to `device-code`, so leaving the key out gives you this flow. The app displays a short verification code and opens the Microsoft sign-in page in the user's default browser. There, the user types in the code and approves access. One prerequisite sits on the Entra ID side: the app registration needs **Allow public client flows** enabled, because Entra ID rejects device-code sign-in without it.